**Pre-flight checklist for one hill-climbing round**

Use this list when iterating on a Claude-powered app against a fixed eval, with an analyzer subagent proposing each round's change from train-split data.

**Before the analyzer starts, confirm that its prompt includes:**

- the artifact in its current form;
- the train-split rows from `results.jsonl`, each with the complete `grade` dict, along with their transcripts;
- the metric this round targets, and whether a higher or a lower value is the improvement;
- the guardrail metrics, which must not regress;
- the off-limits list;
- the noise floor for the target metric, that is, how much it varies by chance.

**When the proposal comes back, check that:**

1. *It states a ceiling.* The proposal should count the cases that show the failure behavior and total what the behavior costs the metric across them. That total caps the possible gain.
2. *It goes to the root.* Look for a rewrite of the section that causes the behavior, or a newly added rule or capability. A lightly reworded line does not qualify.
3. *It tests one hypothesis.* The patch may edit many places, but all edits must follow from a single explanation of why cases fail, because the patch is kept or reverted whole.
4. *It carries no passengers.* A fix for date formatting does not belong in a patch about tool selection. Bundling unrelated fixes is reserved for a breadth pass, used when several gaps are individually too small for the eval to measure.